# Briefing: why build-mcp-server defaults to remote streamable HTTP

**Recommendation.** In Phase 2, where a deployment model is chosen, the `build-mcp-server` skill from Anthropic's mcp-server-dev plugin instructs Claude to be opinionated and recommend a single path. Its default is a remote streamable-HTTP server, a hosted service that speaks the Model Context Protocol (MCP) over streamable HTTP. The skill recommends it for anything wrapping a cloud API and sets one exception: a server that must touch the user's local machine.

**Reasons the skill gives.**

- Installation has zero friction, since users only add a URL.
- A single deployment serves all users, and upgrades stay under the developer's control.
- OAuth flows work properly, because the server can handle redirects, DCR and token storage.
- The server works across Claude desktop, Claude Code, Claude.ai and third-party MCP hosts.

**Link to authentication.** The third reason connects to a discovery question about the upstream service. If that service has no auth or uses an API key, the skill calls the case straightforward. If it uses OAuth 2.0, a remote server is needed, with support for one of two auth flows, CIMD or DCR. CIMD is the preferred one, and `references/auth.md` covers the details.

**Ways to deploy.** The skill offers two routes to a running remote server.

| Route | Description | Reference file |
|---|---|---|
| Cloudflare Workers | The fastest deploy, from zero to a live URL in two commands | `references/deploy-cloudflare-workers.md` |
| Portable Node/Python | Express or FastMCP, running on any host | `references/remote-http-scaffold.md` |